The Taokeh connector, which links Claude to one company in the Taokeh accounting software for Malaysian small businesses, lists these among its tools: `ap_aging`, `ar_aging`, `asset_register`, `balance_sheet`, `bank_reconciliation_report`, `bank_reconciliation_status`, `bank_review_queue`, `business_snapshot`, `cash_forecast`, `cash_position`, `channel_summary` and `counter_day`. The same listing in the Claude marketplace also shows tools that create drafts.